Hana, a QA tester, has a browser tab open on a coding session that runs on her desktop. The terminal on the desktop now says `Trusted devices now required — run /remote-control to start a new session`, and she wants to keep working from the browser.

Her tab uses Remote Control, which connects claude.ai/code or the Claude mobile app to a local Claude Code session. That session started without the Trusted Devices requirement, which now applies to her. At the Claude Code prompt in her terminal she runs `/remote-control`, which starts a new Remote Control session, and then she opens that session from her browser or phone.

The new session has a different URL from the old tab, and her browser or phone might not show the conversation's earlier messages. If she has set `DISABLE_TELEMETRY` or `DO_NOT_TRACK`, she checks Remote Control's requirement for those variables before starting.